Admin status in the applicant's own Anthropic organization is required to apply for zero data retention (ZDR) from a Claude Platform vendor's enrollment link; nobody else at the vendor's customer (the end customer) can apply. An end customer that has no Anthropic organization creates one from the link. One that Anthropic already approved skips the application and links the user profile that the vendor created for it.